# Where each request setting lives: cURL, `ant` and Go on Amazon Bedrock

A call to Claude on Amazon Bedrock's `bedrock-runtime` endpoint involves a destination, a model and an API version. Tools place them differently.

**cURL** spells everything out. For Claude Opus 5.6, region and model both sit in the URL, `https://bedrock-runtime.us-west-2.amazonaws.com/model/global.anthropic.claude-opus-5-6/invoke`. The JSON body holds `"anthropic_version": "bedrock-2023-05-31"`, `max_tokens` and `messages`, under the header `content-type: application/json`.

**`ant`**, Anthropic's CLI, uses flags. Running `ant messages create` with `--model global.anthropic.claude-opus-5-6`, `--max-tokens 1024` and `--message '{role: user, content: "Hello, world"}'` defines the request. In the latest version, `ANTHROPIC_BEDROCK_REGION=us-west-2` or `--bedrock-region` selects Bedrock, and signing uses the default AWS credential chain unless `AWS_BEARER_TOKEN_BEDROCK` is set. The destination can be overridden by `ANTHROPIC_API_KEY`, `ANTHROPIC_AUTH_TOKEN`, a profile (`--profile`, `ANTHROPIC_PROFILE`), Workload Identity Federation variables or another cloud platform's settings, so these stay unset. `ant auth status`, given the same region, should mark `Bedrock` as `(active)`. The API version is implicit: `2026-10-21`. Models numbered 4.6 or lower don't support it on Bedrock and need a stdin request body with `anthropic_version` set to `bedrock-2023-05-31`.

**Go** puts the destination in a client option backed by the default AWS credential provider chain, and the model in a struct:

```go
client := anthropic.NewClient(bedrock.WithLoadDefaultConfig(context.Background()))
message, err := client.Messages.New(context.Background(), anthropic.MessageNewParams{
	Model:     "global.anthropic.claude-opus-4-6-v1",
	MaxTokens: 256,
	Messages: []anthropic.MessageParam{
		anthropic.NewUserMessage(anthropic.NewTextBlock("Hello, world")),
	},
})
```

The answer is in `message.Content`. Because the latest SDK also defaults to `2026-10-21`, this Claude Opus 4.6 call needs an earlier, pinned SDK version.

Claude Opus 5.6, used in the first two cases, is a Covered Model, so its data retention requirement must be met first.